**Setting consistent response requirements across a Claude project**

Some work needs Claude to respond the same way in each conversation: formally, at a certain level of expertise, or from the perspective of a particular industry. Inside a Claude project, these requirements can be written once and saved, along with desired outcomes and background on the goal. All chats in that project then follow them, in combination with the user's own preferences. The setting that holds this guidance is called project instructions.